Discord is the name of a plugin listed in the Claude plugin marketplace on claude.com. It provides a Discord channel for Claude Code, and its listing describes it as a messaging bridge with built-in access control. Access control is part of the plugin itself. The listing's own summary reads: "Discord channel for Claude Code — messaging bridge with built-in access control."